`/lint` and `/test` are slash commands of the example `code-quality` plugin, shown in the plugin-structure skill's standard plugin example being typed inside a `claude` session. In the illustrative output, `/lint` sorts findings into Critical Issues, Warnings and Style Suggestions, each with a file and line number. `/test` reports passed, failed and skipped counts, a coverage percentage, untested files and details of failed tests. The skill is part of Anthropic's plugin-dev plugin. An excerpt of the sample:

```
$ claude
> /lint
Running linter checks...

Critical Issues (2):
  src/api/users.js:45 - SQL injection vulnerability
  src/utils/helpers.js:12 - Unhandled promise rejection
```